The exit ticket in a social studies lesson from Anthropic's `k12-lesson-plan-creation` skill has students answer the lesson's supporting question with a claim plus one or two pieces of cited evidence, adjusted by grade band. It is sized to the minutes remaining in the period, is never a take-home essay, and has 2–3 success-criteria bullets. After it, "If you adapt this lesson" names the 2–3 parts the lesson depends on, including its central organizer or source-work structure, each with a one-sentence reason grounded in the standard.